**The input itself can be why retries keep failing**

Consider a schema that demands a company name while the message being processed mentions no company, or a message whose content has no place in the schema at all. Submitting such a Claude API structured outputs request repeatedly might not help. It should be recorded in a log or handed to a person, not silently discarded. On Claude models later than Claude 5.5, the stop reason to watch for in these cases is `schema_enforcement_failed`.